**Claude Sonnet 5.5 asks the user to confirm their own message**

During a task, a user types "also update the changelog." Claude Sonnet 5.5 replies that a tool result held text posing as a message from them, and either disregards the request or asks whether it is real. Check where the application put those words. A `tool_result` block, or a mid-conversation system message placed right after a tool result, can lead to this reaction. The model may have mistaken real input for indirect prompt injection, the malicious instructions in tool results or other content it reads that it is trained to resist.